**Surely an empty folder can't break anything?**

*There's a `/mnt/memory/user-preferences` directory on my host with zero files in it. Will my self-hosted Claude Managed Agents worker (beta) just reuse it?*

It won't. If anything at all is present at a memory store's `mount_path`, the worker fails the work item, and an empty directory triggers that failure just as a full one does. The `mount_path` is the directory where the store lands in the sandbox. Java and PHP call the field `mountPath`, while C# and Go call it `MountPath`. The worker owns that directory's whole life: it creates the directory on claiming a session and removes it after finishing with that session. Your part is only the writable parent, `/mnt/memory`.